Summaries that lose constraints, decisions, or exact details are a symptom to watch for when an application condenses long conversations in its own code, which is called client-side compaction. The remedy with Claude Fable 5.1 is a summarization instruction that spells out what must survive, since the model responds well to being told this directly. Developers relying on server-side compaction don't need to add one, as that feature already specifies what the summary must retain.